**FAQ: running your own commands through Claude Code settings**

*Can Claude Code run my scripts at set moments?*
Yes. The `hooks` setting runs your own commands at points in Claude Code's lifecycle, and each such command is called a hook.

*We use HTTP hooks. Can we control which environment variables end up in their headers?*
`httpHookAllowedEnvVars` exists for that purpose. It limits the environment variables that HTTP hooks can put in headers.

*Can my own tool provide the file list that appears after I type `@`?*
It can. Through `fileSuggestion`, a command of yours supplies the `@` file autocomplete.

*How do I refresh Google Cloud credentials with our own script?*
Configure `gcpAuthRefresh`, which refreshes Google Cloud credentials using a command you provide.

*Is there a way to stop skills from running shell inline?*
Use `disableSkillShellExecution`. It covers both skills and custom commands, stopping them from running inline shell.

*Does one key turn several of these off together?*
`disableAllHooks` turns off hooks, a custom status line and a custom `@` file suggestion command at once.

*Which file do these keys belong in?*
All of them have the `Any file` scope. That permits user settings in `~/.claude/settings.json`, project settings in `.claude/settings.json`, local settings in `.claude/settings.local.json`, and the managed settings that an organization deploys.